An `extraHeaders` entry in the Anthropic PHP SDK takes the place of the header it matches, and that includes headers the SDK sets by default. Some headers do not follow this rule. `Authorization` is one example: the SDK sets it itself when the client's token comes from a CLI sign-in or from Workload Identity Federation. Betas have a separate route too, so pass them through the `betas` parameter of a beta method instead of adding an `anthropic-beta` header.

```php
use Anthropic\RequestOptions;

$options = RequestOptions::with(
    extraHeaders: ['my-header' => 'value'],
);
```